The tool search tool on Claude Platform is enabled through the request's `tools` array, on Claude 4.5 and later models. The array includes a tool search entry and every tool definition, even those that are deferred. A deferred tool is one marked `defer_loading: true`, which keeps it from loading into Claude's context up front. This Python list, passed as `tools` to `client.messages.create`, shows the arrangement:

```python
tools = [
    {"type": "tool_search_tool_regex_20251119", "name": "tool_search_tool_regex"},
    {
        "name": "get_weather",
        "description": "Get the weather at a specific location",
        "input_schema": {
            "type": "object",
            "properties": {"location": {"type": "string"}},
            "required": ["location"],
        },
        "defer_loading": True,
    },
]
```